**Why does changing a service account's name show up as a replacement?**

*I edited only the name of a service account in my Anthropic Terraform config, and Terraform wants to replace it. A federation rule targets this account. How do I get through this safely?*

That's expected: with the Anthropic Terraform provider, a rename replaces the service account. When a federation rule targets the account, do it in this order:

1. Add `lifecycle { create_before_destroy = true }` to the service account.
2. Turn off deletion protection on it, and apply that change alone.
3. Change the name, and apply.
4. Set `deletion_protection = true` again, and apply.

Step 1 controls the ordering. With `create_before_destroy`, Terraform creates the new account and updates the federation rule first, and archives the old account only after that.